**RBAC Roles in the Claude API: an overview of the beta endpoints**

The Claude API has a group of beta organization endpoints for reading RBAC Roles. RBAC is the usual abbreviation for role-based access control, an approach in which permissions are attached to roles. Three endpoints in this group work together, and each of them uses the HTTP `GET` method.

The first, List RBAC Roles, covers the whole organization. A request to the following path lists the RBAC Roles in the organization:

```
GET /v1/organizations/rbac_roles
```

The second, Get RBAC Role, narrows the view to one role. Its path adds a placeholder, `{rbac_role_id}`, which the caller replaces with the ID of the role to retrieve:

```
GET /v1/organizations/rbac_roles/{rbac_role_id}
```

The third, List RBAC Role Permissions, answers a different question about that same role: what it grants. Its path extends the single-role path with a `permissions` segment:

```
GET /v1/organizations/rbac_roles/{rbac_role_id}/permissions
```

The three paths are nested. All of them begin with `/v1/organizations/rbac_roles`; adding a role ID selects one role, and adding `/permissions` after the ID selects the permissions that the role grants.

Alongside the endpoints, the beta RBAC Roles reference defines a type named `BetaRBACRoleSource`. It is a union, meaning that a value takes one of a fixed set of forms. Here there are two forms, `BetaRBACRoleSourceBuiltIn` and `BetaRBACRoleSourceCustom`.